**Why Claude says "I don't have a tool for that" on a connected service**

A member of a Claude Enterprise organization may be able to search Jira through Claude yet hear "I don't have a tool for that" after asking for a new ticket, with no error shown. That outcome is expected when the member's custom role blocks the ticket-creation tool, because Claude sees only the tools the role was granted. The setting behind it is per-tool permissions: on the role's Connectors tab, the Jira connector is at "Custom" and the tool in question is at "Blocked."